**Q: How is the G-spread worked out in `/analyze-bond-rv`? I'd like to know which curve it's measured against.**

It is measured against the risk-free yield curve for the bond's own currency. Step 3 of the `/analyze-bond-rv` command, in the LSEG Financial Analytics Plugin from the anthropics/financial-services repository, tells Claude to call the `interest_rate_curve` tool in two stages: list first, then calculate. Claude then interpolates that curve at the bond's maturity to compute the G-spread, the bond's spread over the risk-free curve at that point. The G-spread is reused in the next step, where the credit curve spread at the matching maturity is subtracted from it, and it also appears in the report's spread decomposition.